**`XDG_DATA_HOME` with the Agent Proxy `download` and `doctor` commands**

`XDG_DATA_HOME` is an environment variable that the systemd unit of Claude Code's self-hosted Agent Proxy may set. If it does, add `env XDG_DATA_HOME=<path>` after `-H` when running both `claude self-hosted-agent-proxy download` and `claude self-hosted-agent-proxy doctor` on the VM:

```bash
sudo -u agent-proxy -H env XDG_DATA_HOME=<path> /var/lib/agent-proxy/.local/bin/claude self-hosted-agent-proxy download --key-file /etc/agent-proxy/agent-proxy-key
```

The `download` command should also use the same key file and corporate egress proxy settings as `doctor`.